**`workspace` and `platform` in a workload authorization grant**

`workspace` is the ID of the workspace that the agent's session runs in, and `platform` has the value `managed_agents`. Anthropic sets both in a Claude Managed Agents workload authorization grant, the short-lived JWT that identifies an agent and its organization to an OAuth authorization server. The feature is in beta and available by request.

```json
{
  "workspace": "wrkspc_01JwQvzr7rXLA5AGx3HKfFUJ",
  "platform": "managed_agents"
}
```